**Audience checking in Anthropic federation rules**

A JWT presented under an Anthropic federation rule (an authorization rule binding an external OIDC identity to Anthropic) always has its `aud` claim checked. By default the claim must equal the audience that Anthropic expects for the issuer. A rule can replace that default with its own value, which is compared exactly, against any element if `aud` is an array. The override lives in the `audience` field of the rule's `match` conditions, written `match.audience`.